**Q: Complete beginner here. My Claude subscription is for chatting, but I'd like to build a small app on the API. Does the subscription help with that at all?**

It does if you're on Max, Ultra, or Team, and discounted Team plans count too. Those plans come with monthly credits for the Claude API, which you can spend on building and running your own applications and agents.

To claim them, you link your plan to an organization in the Claude Console at platform.claude.com. From then on, credits land in that organization each billing cycle, or monthly if your plan is annual. Claude Platform doesn't require a payment method for this. Free, Pro, and Enterprise plans aren't eligible, and the credits aren't available on any cloud platform.